# Planning long-running work in local Code sessions

Work that runs for hours in Claude Desktop can be shaped by usage limits, session limits and approval prompts. Each changed in the v5.11492 releases, and each deserves a check before you walk away from the computer.

Start with the plan's usage limit. As of v5.11492.5 (2026-11-13), a workflow in a local Code session pauses on reaching the limit of your Claude plan and resumes after the reset. The resumption is conditional. "Auto-continue when limits reset" has to be on, and the reset has to come within a day.

Next, consider how far the work can branch. Version 5.11492.0 (2026-11-12) let a session started by Claude open more sessions for its task without asking you. This applies in Auto mode, in local Code sessions, when Auto's check permits it. One typed message allows 10 such sessions at most, and no more than 5 run at once. A task split into 8 sessions fits the per-message limit, but the 8 can't all run together.

Last, look at shell prompts on macOS and Linux. Version 5.11492.5 made most sandboxed commands ask first in Manual and Accept edits, while Auto mode checks many of them. A routine can therefore stop at a prompt. The earlier behavior returns with this entry in `~/.claude/settings.json`, creating it if needed:

```json
{
  "sandbox": {
    "autoAllowBashIfSandboxed": true
  }
}
```